Ten for the entire run and at most three at a time: those are the limits on additional questions that the judge sub-agent may pose in the math-proof plugin's `/math-proof:siege` skill. The option is open only where the brief for a draft or refine step permits it. Numbering continues from the next unused value, and the existence of `extra_q10.md` in the run directory `DIR` marks the budget as spent. These questions are the extra queries, stored as `DIR/extra_q{k}.md`.